Sending and receiving email through Resend from Claude is the job of a marketplace plugin that bundles agent skills together with an MCP server. The skills address integrating the email API, running an agent inbox, using the command line, building with React Email components and following best practices for deliverability. The bundled server is the Resend MCP server, and the whole package appears in the Claude plugin marketplace under the name Resend.